Priya tests a desktop accounting app by letting `claude-sonnet-5-6` click through it over VNC. Her close-up captures come out blurry on one test machine, and she wants the model to stop requesting them there without deleting her code.

She is using the beta computer toolset (`computer_toolset_20260801`) in the Anthropic Python SDK, a single `tools[]` entry that bundles desktop tools such as `screenshot`, `left_click` and `zoom`. Her driver, `MyDesktop`, subclasses `BetaAbstractComputerToolset20260801` and passes its keyword options on to `super().__init__`. The constructor option `configs` turns an individual tool off by name:

```py
desktop = MyDesktop(backend, confirm=confirm, configs={"zoom": {"enabled": False}})
```

Her `zoom` method stays in the class, and the other tools she implemented remain available. The `confirm` argument, her approval callback, is still there because the constructor requires one while `type`, `key` or `hold_key` is enabled.